**Can someone explain step by step how one dropped connection hangs a Claude Managed Agents session? I need it for a postmortem.**

It takes four steps:

1. Your client disconnects while an `agent.tool_use`, `agent.mcp_tool_use` or `agent.custom_tool_use` event is still unresolved.
2. The session idles.
3. Your client reconnects.
4. The SSE (server-sent events) stream has no replay, so the client doesn't see the pending call again and never resolves it.

For the action items, run the same routine on every connect and reconnect: open `GET /v1/sessions/{id}/events/stream`, fetch `GET /v1/sessions/{id}/events`, dedupe by event ID, and only then proceed. That surfaces the pending call so you can answer it with `user.tool_confirmation` (when `evaluated_permission` is `ask`) or `user.custom_tool_result` (for a custom tool's call).